`claude_artifact_connector_share_revoked` is the Claude Compliance API activity type (GET `/v1/compliance/activities`) for revoking a member's share of a connector (MCP server) on an artifact. The actor is whoever revoked it, or the system when the sharing member was found to have view access only. Shares can also stop working, temporarily or permanently, without this record. Examples are deletion of the artifact, the member removing the connector, removal of the member's account, the member not opening the artifact for a long time or no longer having direct access to it, and an administrator turning Live sharing off.